**I assumed the daily brief only reads the legal team's own chat channels. Would a direct message asking me to look at an NDA be missed?**

That assumption is too narrow. When chat is connected, the `/brief` skill in Anthropic's legal plugin (GitHub repository anthropics/knowledge-work-plugins) tells Claude to scan four things for `/brief daily`. Overnight messages in legal team channels are one of them. Direct messages requesting legal input are another, which covers your NDA (non-disclosure agreement) example. The remaining two are escalations or urgent requests, and mentions of legal-relevant topics, for which the skill lists contract, compliance, privacy, NDA and terms. If chat is not connected, none of this is scanned, and the brief should list chat under Sources Not Available.